Workload Identity Federation, which lets workloads reach the Claude API with tokens from their own identity provider, depends on three resources configured in the Claude Console: a service account (`svac_...`), a federation issuer (`fdis_...`), and a federation rule (`fdrl_...`). No workload can federate until all three exist. Read together, they state that "tokens signed by issuer X, with claims that look like Y, may act as service account Z."